**One set of sign-in requirements for every Claude app**

A two-person team runs a bike-rental booking tool, and they have drafted a task list with separate login work for the web, the desktop, phones and the terminal. Their tool is a remote MCP server, a server that people use in Claude as a connector.

They can fold those tasks into one. The same authentication infrastructure backs claude.ai, Claude Desktop, Claude mobile, Claude Code and Cowork, so Claude's authentication requirements for remote MCP servers apply to all five. The team picks an authentication type once (OAuth 2.0, a static credential in a request header, or no authentication) and meets one set of requirements.

One OAuth requirement in that set names a single product: Claude Code's loopback redirect needs a port-agnostic match for `localhost` as well as `127.0.0.1`.